**A supplier quoted "$410 for 200". Why doesn't claude-for-manufacturing just divide and give me a unit price?**

The plugin's supplier-bid contract records only what the supplier stated, and a lot price is not a unit price. Such a bid gets `unit_price: null`, with the supplier's wording kept verbatim in `as_quoted`:

```yaml
  - quantity: 200
    uom: each
    unit_price: null
    as_quoted: "$410 for 200"
```

Dividing $410 by 200 is the buyer's normalisation, which the mandated response format (the format the quote package asks suppliers to use) exists to avoid. The bid comparison in `supplier-quote-request` may still display the division, labelled *derived from a lot price, not quoted*, but it never ranks bids on that figure.